# Pairing session: one Claude request with a screenshot and a logo

Two engineers are building a Messages API request that asks Claude to find a button in a screenshot while using a company logo as a visual reference.

**Ines:** I want the API to refuse the screenshot if it is too large, because we click on the returned coordinates. Will that strictness also reject the logo?

**Tomas:** It won't. The `oversized_image` setting belongs to each image block, and a block is checked against its own value only. Mark the screenshot `"error"` and omit the field on the logo, which then gets the default, `"downsize"`, and is resized automatically.

```json
[
  {
    "type": "image",
    "source": { "type": "base64", "media_type": "image/png", "data": "..." },
    "transformations": { "oversized_image": "error" }
  },
  {
    "type": "image",
    "source": { "type": "base64", "media_type": "image/png", "data": "..." }
  }
]
```

**Ines:** My draft had `transformations` beside `data`.

**Tomas:** Move it up one level. It sits beside `type` and `source` on the block, as in the first entry, which is our screenshot.

**Ines:** We also use the server-side fallback beta. Could another model end up with a shrunken screenshot?

**Tomas:** In every mode of that beta, an image marked `"error"` is never served resized.

**Ines:** Suppose the API can't work out the screenshot's size at all.

**Tomas:** Then it rejects the marked image and doesn't pass it through. The message differs from the resize one: it says the image's source dimensions could not be determined. Our handler should treat it as its own case.